**Half our Claude traffic doesn't go through the Anthropic SDK. Will registering a tracer provider still capture it?**

*Some scripts use their own HTTP client, and an older service uses the OpenAI SDK.*

No. Registering a tracer provider sets up OpenTelemetry SDK tracing, whose coverage is limited to clients that use the Anthropic SDK. Your HTTP scripts and the OpenAI SDK service fall outside it. API tracing, in which the Claude API produces the spans, covers any client, the OpenAI SDK included. That coverage holds whether API tracing runs alone or alongside SDK tracing. Keep in mind that API tracing requires the Admin permission and is set up by adding a destination in the Claude Console or with the Admin API.